The Workload identity page in the Claude Console, at `platform.claude.com/keys/workload-identity`, is where the Anthropic side of Workload Identity Federation (WIF) for AWS is configured. Clicking **Connect workload** and selecting the **AWS** tile starts a wizard. The wizard walks through registering the issuer, creating a service account, and creating a federation rule. As an alternative, the same values can be sent to the Admin API.